The API Selection Guide is a document in the team-chat skill of the Zoom Plugin, a partner-built Claude plugin stored at `partner-built/zoom-plugin` in Anthropic's knowledge-work-plugins GitHub repository. Its file is `skills/team-chat/concepts/api-selection.md`. The guide explains that Zoom Team Chat offers two distinct APIs for different use cases, the Team Chat API and the Chatbot API, and it tells developers to pick the right one before they write any code.